**Dialogs that never reach a remote channel**

Someone waiting on a chat app for a project trust dialog or an MCP server consent dialog from Claude Code will not see it there, since those two show up in the local terminal and nowhere else. The prompts that can travel to a remote device are approvals for tool use, for example a `Bash` command, a `Write`, or an `Edit`. That boundary defines the scope of permission relay in Claude Code channels, the research preview feature built on MCP servers that push events into a session.